Hookify's help covers import errors and patterns that fail to match. For import errors, it advises verifying that the hookify plugin is installed correctly and that Python 3 is available:

```bash
python3 --version
```

For a pattern that doesn't match, it advises testing the regex separately, checking for escaping issues by using unquoted patterns in YAML, and trying a simpler pattern first before refining it.